The regulatory affairs manager at a small device company has drafted wording on pausing a trial, and her chief executive asks what it would take to start again after a pause. The clinical-trial-protocol skill in Anthropic's anthropics/healthcare repository carries an FDA protocol template whose Section 10.1.2, Study Discontinuation and Closure, closes its example text with that answer.

The sentence reads: "Study may resume once concerns about safety, protocol compliance, and data quality are addressed, and satisfy the sponsor, IRB and/or Food and Drug Administration (FDA)." IRB stands for Institutional Review Board. Resumption therefore has two parts: the concerns about safety, protocol compliance and data quality are addressed, and the result satisfies the sponsor, the IRB and/or the FDA. The sentence is example text provided as a guide, so she can include it as written or tailor it to the company's protocol.